Nadia is building a small booking tool for music teachers. Each teacher should see their own profile, view their upcoming Zoom lessons and schedule new ones, and she needs to know which permissions to request.

The authorization-patterns reference in the partner-built `zoom-plugin` of the anthropics/knowledge-work-plugins repository covers her case. It pairs each operation on a user's own resources with two OAuth scopes, the named permissions a token carries. One is a user-level scope, and the other is an admin scope for Server-to-Server (S2S) use:

- Get own user info: `user:read`, or `user:read:admin`
- Get own meetings: `meeting:read`, or `meeting:read:admin`
- Create a meeting for self: `meeting:write`, or `meeting:write:admin`

Because each teacher acts only on their own data, the user-level column covers all three features: `user:read`, `meeting:read` and `meeting:write`. An S2S integration would use the `:admin` versions.